Short "done" messages, no opening commentary and a small number of bundled tool calls are typical signs of a Claude request running on a reduced token setting. A file-cleanup agent, for instance, may handle several operations in one call and report back in a line. The control behind this pattern is effort (`output_config.effort` in the Messages API), available on models such as Claude Sonnet 4.6 and Claude Sonnet 5. It reaches tool behavior because it governs the calls themselves as well as the explanations that surround them.